**Stating the end goal upfront in a financial prompt to Claude**

The end goal is the final outcome that your financial analysis is meant to serve, such as valuing a company or comparing the operational efficiency of several automakers. Stating it upfront, at the start of your prompt, lets Claude suggest appropriate approaches for reaching it. This is one of the basic habits for prompting Claude efficiently on financial analysis work.